`cleanupPeriodDays` and `desktopSessionCleanupPeriodDays` are Claude Code settings whose placement matters in macOS managed preferences profiles. As of Claude Code 2.1.345, they are ignored again when they appear under `Settings`, which matches the behavior before version 2.1.341. To take effect in such a profile, both must be set outside `Settings`.